**Q: Claude Agent SDK hooks: which events?**

Hooks in the Claude Agent SDK are callbacks that fire on a fixed set of lifecycle events. These include `UserPromptSubmit`, `PreToolUse`, `PostToolUse` and `Stop`, and there are others beyond those four. The SDK triggers them when the event occurs; the model doesn't choose the timing.

You attach a hook by event name. The guided demo in Anthropic's Agent SDK workshop, written in Python, registers its memory hook on the event that fires whenever a user message is about to be sent to the model:

```python
hooks = {"UserPromptSubmit": [memory_hook]}
```

Here `memory_hook` is the demo's hook that reads saved memories and adds them to the model's context.